**What the `stop_reason == "tool_use"` check detects**

`stop_reason == "tool_use"` is the test that exposes truncated input on Claude API tools using `eager_input_streaming`. Any other stop reason can interrupt a `tool_use` block, the content block carrying a tool call, before its input is finished. Parsing will not reveal the problem, because a truncated input usually comes out as a valid partial object. A client should run tools only when the test passes:

```python
if stop_reason == "tool_use":
    ...  # validate the input, then run the tool
```